Priya supports a billing service and keeps a text file of canned prompts. Whenever something breaks, she opens a terminal, changes into the right folder, starts Claude Code and pastes one in. She would like a single click to do all of that, without the prompt running before she has looked at it.

A Claude Code deep link fits. It is a `claude-cli://` URL that opens Claude Code in a new terminal window, and it can carry both a working directory and a prompt to pre-fill:

```text
claude-cli://open?cwd=/srv/billing&q=Check%20recent%20commits%20to%20main.
```

The prompt appears in the input box but is not sent until Priya presses Enter. Links open on her machine once she has sent a prompt in an interactive Claude Code session there.